**Session `metadata` as a pointer to files and repositories**

The `metadata` argument of `sessions.create` is the way to tell your own infrastructure which inputs a self-hosted Claude Managed Agents (beta) session needs:

```python
sessions.create(metadata={...})
```

Put pointers to the files or the repository in it. Your orchestrator then fetches the files or clones the repository before it dispatches the work. This step is needed because Anthropic mounts `file` and `github_repository` resources into the container only in a `cloud` environment and does no such mounting in a `self_hosted` one.